The agent selection for risk detection, the session review feature of self-hosted Claude Managed Agents, is set for the first time during setup. Open **Risk detection** in the console, click **Turn on risk detection**, and uncheck whichever agents should be left out. The choice isn't permanent. To revise it later, click **More actions** (⋯) and then **Select agents**.